"Tool use with Claude" is a module of the Claude Academy course "Building with the Claude API". Following an introduction and a project overview, it teaches tool functions, tool schemas, handling message blocks and sending tool results. It next covers multi-turn conversations with tools, implementing multiple turns, using multiple tools and fine-grained tool calling. The last two lessons are on the text edit tool and the web search tool, and a quiz on tool use closes the module.